**How to bring up an MCP tunnel manually, without programmatic access**

This procedure applies to MCP tunnels on Claude Platform (research preview) when you have created a tunnel in the Claude Console and skipped programmatic access, the mode in which your stack fetches the token and registers a certificate by itself. In the manual flow you do both by hand.

1. **Copy the tunnel token.** On the tunnel's detail page, click the eye icon (**Show token**), then the copy icon, and paste the value into your tunnel stack's secret store. The reveal is recorded in the Compliance API activity log for your organization, as any later rotation will be.

2. **Register your CA certificate.** Scroll to **Certificates** and click **Add certificate**. Supply it in one of three ways: click **Choose file** and pick a `.pem`, `.crt` or `.cer` file, drag the file onto the text area, or paste the PEM block. The size limit is 8 kB. Private-key material is refused, and so is anything other than a BEGIN CERTIFICATE block. Click **Add certificate** to finish. You should see the fingerprint and expiry in the list and a higher slot count in the section header.

3. **Deploy the tunnel stack.** A tunnel that exists only in the Console moves no traffic. The stack must be running inside your network and dialed in with the tunnel token. Use Docker Compose for a single host or Helm for a Kubernetes cluster. Either one works with the manual flow, and either one also works with programmatic access. Supply the token and your server certificate to the stack as secrets.